**Study questions: responsive and well-grounded answers from the Claude API**

**How can an application show Claude's answer before it is finished?**
It streams the response. With streaming, the Messages API sends output piece by piece over server-sent events, and the application handles each piece on arrival. The user watches the answer form in real time.

**Does the stream carry only text?**
No. A delta is one incremental piece of a streamed response, and Messages API streams include three kinds: extended thinking deltas, tool use deltas and text deltas. An agent that thinks and calls tools can therefore be streamed as well as a plain chat reply.

**A team streams answers about its product manual. The replies feel quick, but some contain statements that the manual does not support. Will streaming help?**
Streaming addresses perceived responsiveness. Unsupported statements are hallucinations, and they call for other techniques. One is allowing uncertainty, so that an admission of not knowing counts as an acceptable answer. Another is grounding the response in direct quotes, here passages taken from the manual. The third is verifying claims with citations.

**Can these be combined?**
Streaming concerns how the response is delivered, while the three hallucination techniques concern what the response contains. The team can request a quote-grounded, cited answer and deliver it as a stream.

**Which should the team work on first?**
The prompt comes first. It is better to engineer a prompt that performs well without constraints and to apply latency reduction strategies after that, because early optimization might hide what top performance looks like.